**Fibery and its Claude plugin**

Fibery is a modular work platform in which a team builds the tools it runs on. Its listing in the Claude marketplace calls it "an operating system for orgs run by nerds" and says that everything in Fibery can link to everything else, so work never gets lost between teams. According to the same listing, the platform is used by startups, agencies, enterprises and non-profits, and the work they keep there ranges from product roadmaps and customer feedback to sales CRM, hiring, OKRs and client projects.

The Fibery plugin, listed at claude.com/marketplace/plugins/fibery-connector, does two things: it connects Claude to a user's Fibery workspace, and it teaches Claude how to build in Fibery. The listing's premise is that a person describes a process, such as a roadmap, a CRM pipeline, hiring or OKRs, and gets it set up in Fibery.

A user has three starting points. The first is a description in the user's own words, which might cover sprints and bug tracking, a content calendar, a company wiki, or a process that no template covers. The second is an existing process doc. The third is a ready-made recipe, and the listing names Shape Up as an example. Whichever route a team takes, the listing sums up the arrangement in one sentence: "Describe how your team works, and Claude builds it."